Esc and Ctrl+C are easy to confuse in the terminal view of `ant beta:sessions connect`, the `ant` CLI command for attaching to a Claude Managed Agents session. Esc acts on the agent: it sends `user.interrupt` and stops the work in progress. Ctrl+C acts on the terminal alone: it detaches while the session carries on, and Ctrl+D on an empty input does the same. A later reconnect loads the full history again.